For reading back retained data from a customer-held Enterprise Frontier Safeguards (EFS) S3 bucket, Anthropic uses an IAM role confined to six folders: `slab/`, `media/` and `slab-manifest/`, each at the top of the bucket and again under `safeguards-data/`. There it can fetch objects and versions (`s3:GetObject`, `s3:GetObjectVersion`) and list them (`s3:ListBucket`, `s3:ListBucketVersions`). On the bucket's KMS key it has `kms:Decrypt` and nothing more. The CloudFormation template calls this role `anthropic-efs-${RoleDigest}-read`, where RoleDigest is a 20-character value particular to the stack.